**Q: I'm new to prompting and my team reaches Claude through Bedrock. Does Anthropic have a course for that setup?**

Yes. Anthropic's Prompt Engineering Interactive Tutorial has a Bedrock Edition, kept in the `prompt_engineering_interactive_tutorial/AmazonBedrock` folder of the anthropics/courses repository on GitHub. Its README says the course is intended to provide "a comprehensive step-by-step understanding of how to engineer optimal prompts within Claude, using Bedrock." Prompt engineering here means writing and troubleshooting the prompts you send to Claude, and the course is structured to give you many chances to practice both yourself. It is made up of 9 chapters with exercises and an appendix of more advanced methods.